A custom tool call in Claude Managed Agents (beta), which the C# SDK represents as `BetaManagedAgentsAgentCustomToolUseEvent`, is run by the client and must never be started twice. The risk comes with reconnects. If the client ran the tool but its `BetaManagedAgentsUserCustomToolResultEventParams` failed to send, the session history holds the call with no result. That call looks exactly like one that is still waiting, so the history alone can't show whether it is safe to run.